**Why the Postgres adapter cannot be imported**

After installing the Claude Agent SDK for Python, Mei searches the package for the ready-made code that a colleague said would save agent sessions to Postgres. She finds nothing to import. The code she heard about exists, but it lives outside the installed package.

Version 0.1.64 added three reference adapters for `SessionStore`, the SDK's protocol for storing session transcripts, under `examples/session_stores/`. The S3 adapter writes JSONL part files and mirrors the TypeScript S3 reference. The Redis adapter uses RPUSH/LRANGE lists plus a zset index. The Postgres adapter uses `asyncpg` with jsonb rows. These adapters were not shipped in the wheel, so users had to copy the file they needed into their own project. Mei takes the Postgres file from `examples/session_stores/`, places it in her codebase, and uses it from there.